To have a Claude Managed Agents session stay responsive while tool calls are in progress, enable async tools at the moment the session is created. The value to send is an object, `{"type": "enabled"}`, and in the Managed Agents beta it is assigned to `async_tools`. Doing so alters how the client answers tool calls. In the Python SDK, the argument added to `client.beta.sessions.create` is:

```python
async_tools={"type": "enabled"}
```